The contracts README of Claude for Manufacturing, at `plugins/claude-for-manufacturing/shared/contracts/README.md` in anthropics/claude-plugins-official, makes provenance a rule for all handoff contracts. Provenance here means that a field a skill worked out records the file, page, record or prior job it came from. The README gives its reason: the requirement arises independently for extracted RFQ fields, quote cost lines, cited work orders, recurrence findings and trade study scores, so it is stated once at the contract level instead of separately inside each skill.